### Can Claude's `Authorization` header and a Claude Tag credential coexist?

*My understanding is that Claude Tag only overwrites headers with matching names. So if my credential sets `X-Service-Key`, an `Authorization` header from Claude should pass through untouched, correct?*

Not correct. `Authorization` is a special case. Once Claude's request matches a Bundle credential of type `bearer`, `basic`, `gcp_service_account_key` or `oauth2_jwt_bearer`, Claude Tag removes whatever `Authorization` header Claude sent. That happens even if the credential works through a different header, like your `X-Service-Key`. If the service needs both headers, list both in the `bearer` credential's `headers`, so that the `Authorization` value comes from the credential. This behavior is part of the Claude Tag API, in beta for Claude Enterprise organizations only.